**Reading the tool names of the Udemy Business plugin for Claude: a guide by resource type**

Udemy says that Udemy Business MCP, the integration behind the Udemy Business plugin for Claude, puts its AI-powered skills development platform directly inside the AI tools that people use. The plugin exposes five tools, and each tool's name pairs a verb with a type of learning resource. The table sorts them by the resource that appears in the name.

| Resource in the name | Verb in the name | Tool |
|---|---|---|
| Courses | search | `search_courses` |
| Learning paths | search | `search_learning_paths` |
| Lectures | search | `search_lectures` |
| Labs | search | `search_labs` |
| A course's curriculum | get | `get_course_curriculum` |

Going by these names, an employee who wants a course on some subject is matched by `search_courses`, and one who wants a learning path is matched by `search_learning_paths`. Lectures and labs each have a search tool of their own, `search_lectures` and `search_labs`. Someone interested in the curriculum of a course is matched by `get_course_curriculum`, the single tool of the five whose verb is "get."

Employees are the audience Udemy has in mind for these tools. The company states that personalized search and recommendations are how employees discover and access its expertly curated courses. It also states that this makes learning possible just in time and in the flow of work, with security and scalability that it calls enterprise-grade.

The plugin can be added to Claude from its marketplace page, claude.com/marketplace/plugins/udemy-business, where its tagline is "Search and explore skill-building resources."